**Q: I handle sites for a few different organizations. I assume the Flint plugin limits me to one organization and one edit at a time?**

Neither limit applies. The Flint plugin in the Claude plugin marketplace, which manages websites through Flint's AI website builder, lets you view sites across multiple connected organizations. It also lets you queue up several changes at once, so you do not have to submit one edit and wait for it before asking for another.

Timing of the release is in your hands as well: you deploy to production when you are ready. As an example, you could queue a new pricing page, a revised hero section and a contact form together, and push to production once you are satisfied with them.